**Q: Which role does tool output go under in the Claude Messages API, and how does Claude know which call it belongs to?**

Output from a client tool (one your application runs) travels in a message with `"role": "user"`, wrapped in a `tool_result` block. The link to the call is `tool_use_id`, which repeats the `id` of the `tool_use` block being answered. In Python, where `tool_use` is the block taken from Claude's previous response:

```python
weather = "15 degrees Celsius, partly cloudy"
{
    "role": "user",
    "content": [
        {"type": "tool_result", "tool_use_id": tool_use.id, "content": weather}
    ],
}
```

Note the two uses of `content`. The outer one is the message's list of blocks, and the inner one is the tool's output, which can be a plain string as shown.